`ant profile set base_url` and `env -u ANTHROPIC_BASE_URL` are two safeguards for an `org:admin` token (an organization-level Claude API credential) used with Anthropic's beta Terraform provider. The first is run after the admin login, because an `ant` CLI profile that already exists retains the base URL from its first login. The second goes in front of every Terraform command whenever `ANTHROPIC_BASE_URL` names a proxy or gateway, since the provider can otherwise send the admin token to that host.

```bash
ant profile set base_url https://api.anthropic.com --profile admin
env -u ANTHROPIC_BASE_URL terraform plan
```